**Recognizing a working federation setup for the Claude API**

A token that begins with `sk-ant-oat01-` shows that a Kubernetes pod's projected service account token was accepted and exchanged for Claude API access. It comes with a number of seconds that says when it expires. When verifying Workload Identity Federation, look for these two values in the exchange response: the prefixed token is in the `access_token` field, and the count of seconds is in `expires_in`.